A moving company's quote explainer stops answering, and its error quotes a long identifier that matches nothing in the config file. Convinced the workspace was wiped, the developer prepares to build a new one.

That conclusion is premature. The Claude API's 404 `not_found_error` reads ``Workspace `<uuid>` not found.``, and it identifies the workspace by UUID, while the value sent in the `anthropic-workspace-id` header is a `wrkspc_` ID. The mismatch with the config file is therefore expected.

The message means that the workspace is outside the Developer API key's reach, which has several possible causes. The workspace may indeed not exist. The key may work only in another workspace. With a key scoped to the organization, the key's owner may lack access to the workspace. Checking the key's scope and the owner's access comes before recreating anything.